Because unlinking isn't something you can do yourself, check the details before you tie a cloud account to your Anthropic organization. The process covers Azure subscriptions, Google Cloud projects, and AWS accounts. It needs a brief setup, run inside the cloud by one of that account's admins, to grant Anthropic verification access. The site where you carry out the rest is Anthropic's Verification Portal (https://portal.anthropic.com), and the outcome is called a linked cloud account.